**Design note: project channel configuration kept in version control**

*Problem.* Our team opens a Slack channel for every new project, and Claude needs different instructions in each. Claude reaches these channels through Claude Tag: people mention Claude, and it answers in the thread. We want our own systems, not a person, to configure and audit the channels.

*Approach.* We will use the Claude Tag API, a beta available to Claude Enterprise organizations. Version-controlled configuration is one of its intended uses, along with Terraform management, auditing, enabling Claude only in approved channels, and letting a script give a channel its tools. Connecting a Slack workspace stays in claude.ai and is outside the automation.

*Applying settings.* A Python job calls `client.beta.organization.claude_tag.slack_channels.create` for each channel. For a channel that is already set up, the call replaces the settings in the request and keeps the rest. Deleting a line from our config file therefore leaves the stored value in place if the job simply stops sending it.

*Tools.* Access comes from Claude Tag Bundles, which are named sets of access to tools that can be attached to a workspace or a channel. The same API changes a Bundle's instructions, GitHub repositories, loaded plugins, service credentials, and allowed or blocked domains.

*Audit.* Channel and workspace objects return `settings` and `sources`, each with `enabled`, `instructions`, `model`, `environment_id`, `guest_policy`, and `reply_mode`. We will record `sources` because it names the level behind each stored value.

*Transport.* All requests need `experimental-claude-tag-2026-10-21` in the beta header. The SDK and the `ant` CLI add it automatically, so our job does not set it.